# A conversation about leftover objects in an EFS bucket

Two engineers are looking at the Amazon S3 bucket that their organization uses on Claude Platform as customer-owned storage for Enterprise Frontier Safeguards (EFS, in beta). A workspace is actively using it.

**Mira:** `slab-manifest/` goes back to the first day. Did a cleanup job break?

**Tomas:** There's no job for it. Anthropic's software never deletes under that prefix, and the setup files have no lifecycle rule for it, so the objects pile up.

**Mira:** What about these old ones under `slab/`? Their neighbors are gone.

**Tomas:** Anthropic deletes a `slab/` object only when all of its contents are past their retention period, and it checks each day's objects for just a limited number of days. Anything it hasn't deleted by the end of that stretch stays put. No lifecycle rule from setup picks it up afterward.

**Mira:** And the strays in `media/`?

**Tomas:** They could come from a write that was interrupted or repeated, which can leave objects Anthropic doesn't track anymore. They stay encrypted. A cleanup looks for them monthly, with no promise that it removes them.

**Mira:** Then I'll script a purge for all three.

**Tomas:** Don't. Objects that Anthropic writes should be left as they are, and while a workspace uses the bucket that covers leftovers too. If we really can't keep them, we contact our Anthropic account team.

**Mira:** Is there any exception?

**Tomas:** Deleting the storage destination. In that process we clear what remains in `slab/` and `media/` ourselves, and only after the retention period for the last data has ended and a few more days have passed.